Forward proxy preparation precedes the Helm setup or Docker Compose setup on a new Claude Enterprise MCP tunnel install. The step that sets the forward proxy's address is skipped as long as the install's own files haven't been written. For a running stack or a failed setup, the files already exist and you need them: `values.yaml` on Helm, or `docker-compose.yaml` and `.env` on Docker Compose.